A Claude Science cell map or gene expression view has two download icons with different jobs. The one inside the viewer saves the view as a PNG image. The one at the top of the panel saves the data file. These files include the user's sample names and gene levels, so they should be checked before the chat or a single result is shared.